**`GSSAPIDelegateCredentials` at a jump host in Claude Desktop**

`GSSAPIDelegateCredentials` is one of the SSH settings that Claude Desktop leaves off on its connection to the remote machine of an SSH session, but a jump host is treated differently. A jump host is a machine that the connection passes through on the way to the remote machine. At that intermediate machine, Desktop follows whatever the user's SSH config sets for `GSSAPIDelegateCredentials`. Remove the setting for the jump host unless you want it to apply there.